Kofi, a newly hired office administrator, opens Claude for the first time and finds an empty box. He could type almost anything and has no idea what to say. At lunch his coworkers mention connectors, artifacts, projects and skills, and he nods along, writing the words down to puzzle over later.

Claude 101, a course on Claude Academy about Anthropic's AI assistant Claude, is intended for these beginner questions. It helps with what to type into that empty box, and with what connectors, artifacts, projects and skills are and what they do. Kofi can take his list of unfamiliar words to the course and start with the Orientation lesson. Along the way he learns what Claude is and how to collaborate with it effectively on the goals that matter to him.